After a yearbook-layout tool gives up on a stuck command, thumbnail workers keep running and consuming CPU. The developer's cleanup code stops only the shell and leaves the workers it spawned alive.

The Python timeout pattern for the Claude API's bash tool (`bash_20250124`) signals the whole process group instead. The group is the shell plus every process the command started. The session gets its own group when the bash process is created with `start_new_session=True` in `subprocess.Popen`. When the deadline passes, the handler runs:

```python
import os
import signal

os.killpg(session.process.pid, signal.SIGKILL)
session.restart()
```

Here `session` is the application's persistent bash session object, and `session.process` is its shell process. `os.killpg` ends the hung command and all the thumbnail workers at once. `session.restart()` follows immediately and replaces the dead shell, so Claude's next command has a session to run in.